**`ANTHROPIC_GOOGLE_CLOUD_WORKSPACE_ID`**

`ANTHROPIC_GOOGLE_CLOUD_WORKSPACE_ID` supplies the Anthropic workspace ID to the beta SDK clients for Claude Models on Google Cloud (Anthropic managed), the Anthropic-operated Claude API reached through a Google Cloud project. A workspace ID is required unless a base URL has been set with `ANTHROPIC_GOOGLE_CLOUD_BASE_URL`. If the client has neither a workspace ID nor a base URL, it raises an error.

```bash
export ANTHROPIC_GOOGLE_CLOUD_WORKSPACE_ID="wrkspc_..."
```